The Sentry triage quickstart (`managed-agents/sentry` in the GitHub repository anthropics/claude-quickstarts) runs a scheduled Claude Managed Agent that ranks recent Sentry issues through Sentry's hosted MCP server. Its `skill.md` production notes advise keeping the Sentry OAuth grant read-only. The grant is what the user approves on Sentry's consent screen, which in this quickstart is **Inspect Issues & Events** and **Seer** only. Under that grant, a prompt injection planted in an issue title can at worst read what the on-call engineer could read. If **Triage Issues** were also approved, the same injection could resolve or reassign issues.